**Does Anthropic rotate our tunnel's certificate and connect token automatically, or is that on me?**

It's on your organization. With a Claude Enterprise MCP tunnel, you must replace three things in time, before they expire: the connect token (which authenticates the tunnel client's outbound connection), the proxy's server certificate, and the certificate authority (CA).

Protecting the secrets is also yours. Secure the connect token, the setup token, and the TLS private keys with your secrets-management controls. The private keys of the CA and the server certificate stay with you, and an attacker who has either key plus a connect token can impersonate your proxy.

More broadly, your organization is responsible for all content and traffic that transits the tunnel.